**Q: I assumed the safety plan tool in Claude's crisis resources was something Anthropic built. But the name Koko shows up. Who's that?**

Koko is the organization that provides the safety plan tool. It's a nonprofit that builds free, anonymous mental health tools, and it is not part of Anthropic. The tool helps you make a safety plan, a short personal plan for getting through moments when thoughts of suicide or self-harm come up.

Because Koko is separate, it doesn't see your Claude conversations or account, and it can't address questions about Claude, technical issues, or billing. Those belong at support.claude.com. The crisis helplines shown in Claude come through a different partner, ThroughLine.